**Message history formatting and parallel tool calls**

Message history formatting, meaning how past tool results are arranged in the conversation sent to the Claude API, is the likely cause when Claude calls tools sequentially although parallel calls would be better. The format to use places multiple `tool_result` blocks, each holding one tool's output, in ONE user message. Sending one `tool_result` per turn is the arrangement to replace.